**Stripping screenshots from a browser agent's history**

*To slim down requests, I plan to delete every screenshot from my Claude browser use conversation now and then, leaving only text. Smaller request, same cache, right?*

The cache will not stay the same. With the browser use tool on the Claude API, screenshot presence affects the messages level of the prompt cache, and going from images present to images absent, or the reverse, invalidates the messages cache. The cache is a prefix ordered `tools` → `system` → `messages`, so messages is the last level. Removing old screenshots also edits earlier messages. On models with preserved thinking, editing an earlier message invalidates the thinking blocks after the edit, and a request that sends those blocks back can get a 400 error.